# Limiting folders and plugins in Claude Desktop

An organization that manages Claude Desktop can bound two things: the folders Claude works with and the plugins that sessions load. Four changes from September and October 2026 affected these controls.

## Folders

The key `allowedWorkspaceFolders` lists folders, and a folder can be marked `ro`, which Claude's file tools cannot modify in a local Code session. Release v2.31226.0 (2026-10-08) carried that rule to SSH sessions, with two exceptions. Windows hosts do not enforce it. Neither does a host that has its own Claude Code managed settings, unless those settings set `parentSettingsBehavior` to `merge`.

Three days earlier, v2.19675.1 (2026-10-05) had applied the list to chats. Once the key is set, the only project folders a chat can read are those located inside a listed folder.

## Plugins

Release v2.16120.0 (2026-09-29) introduced `deniedPluginMcpServers`, an array of objects naming blocked plugin MCP servers. In local-file or bootstrap JSON it is written as follows:

```json
{ "mcp": { "deniedPluginServers": [{ "serverUrl": "<string>" }] } }
```

The same release broadened `userPluginMarketplacesEnabled: false`, which acts on marketplaces rather than on individual servers. Marketplaces that the organization did not provision disappeared from every tab, and installs and updates from them were refused. Sessions started by the app drew plugins solely from the organization's marketplaces, the organization plugins directory, the app's own uploads and the user's own skills folder. The setting is reversible, since it deletes nothing: `true`, or no key at all, restores the marketplaces. Earlier releases had blocked only the adding of marketplaces, so updating a device already set to `false` stops plugins from previously added marketplaces from loading.